**A colleague says eager input streaming uses a separate event protocol and we'd need to rewrite our parser's state machine. True?**

No. With `eager_input_streaming: true` on a Claude API tool, the tool call still streams as the same sequence:

```
content_block_start -> input_json_delta × N -> content_block_stop
```

Two things change. Timing is the first: the opening fragment of the tool input arrives immediately, and the fragments are longer. The validation guarantee is the second, because the API stops buffering and validating the parameter before sending it. Your event handling can stay as it is, but the code that consumes the accumulated JSON has to expect invalid input. On Claude Opus 5.6 and Claude Sonnet 5.6, a tool that also sets `strict: true` is still checked, and its input can come all at once at the end.